A `read_only` value of `true` puts a Claude Tag Bundle credential partly outside the reach of the Claude Tag API, which is in beta for Claude Enterprise organizations only. Reading still works: `GET /credentials/{credential_id}`, under `https://api.anthropic.com/v1/organizations/claude_tag/bundles/{bundle_id}`, returns the credential. Changing it doesn't work. Both `POST /credentials/{credential_id}` (update) and `DELETE /credentials/{credential_id}` return `400` with the error code `credential_read_only`. A person has to make the edit or the deletion in claude.ai.